# Reading an IP allowlist job's log, line by line

A nightly job edits a Claude organization's IP allowlist (the addresses allowed to connect) through the Admin API, a beta feature behind `anthropic-beta: admin-ip-allowlist-2026-10-22`. It logs each status, the code from `error.details.error_code`, and any helper field next to that code in `error.details`. These lines were collected over several nights with the allowlist on.

```
POST 409 ip_allowlist_busy
POST 409 ip_allowlist_version_mismatch
POST 400 ip_allowlist_would_lock_out current_ip=198.51.100.7
POST 400 ip_allowlist_cannot_remove_last_range
POST 503
POST 429
GET  403 ip_not_in_allowed_range
```

**Line 1.** Some other change to the organization was underway. The same request can be resent after a few seconds.

**Line 2.** The `ip_ranges_version` that the job sent no longer matches the stored list. The job has to read again, reapply its edit to the fresh list, and send that result.

**Line 3.** The proposed list left out the job's own address. Adding a range that covers `current_ip` fixes it.

**Line 4.** The job sent an empty list. It must keep one range, or someone must first turn the allowlist off in settings.

**Line 5.** The four refusals above saved nothing, but a 503 can mean that the save couldn't be confirmed. As with a timeout or an automatic retry, an earlier attempt may have been stored, so the job waits a few seconds and reads before trying again. If nothing else touched the list, repeating a saved write has no effect.

**Line 6.** An organization gets 60 writes and 300 reads per minute, counted apart from other Admin API endpoints. Writes that change nothing also count. The `retry-after` header gives the wait.

**Line 7.** The job ran from an unlisted address. It should run from a listed one, or try later if its range was only just added.